**Q: I'm writing the env file for a deployment on Claude Models on Google Cloud (Anthropic managed). There's a location variable, right? What value should go in it?**

The variable exists and is called `ANTHROPIC_GOOGLE_CLOUD_LOCATION`, but your file can skip it. Its default is `global`, and `global` is the value to keep. An env file with the project and workspace is enough:

```bash
ANTHROPIC_GOOGLE_CLOUD_PROJECT=my-project
ANTHROPIC_GOOGLE_CLOUD_WORKSPACE_ID=wrkspc_...
```

If your team likes every setting spelled out, add `ANTHROPIC_GOOGLE_CLOUD_LOCATION=global` and nothing different. The beta SDK clients, such as Python's `AnthropicGoogleCloud`, use the location along with the project and workspace ID when they build the endpoint. This applies to the Anthropic-operated offering; Google-operated Vertex AI is a separate product with its own endpoints.